**Editing `upstream.allowed_ips`: two rules**

`upstream.allowed_ips` defines the address ranges allowed for routes on the proxy of a Claude Enterprise MCP tunnel. Its default is the RFC 1918 private ranges. Two rules apply when a route's address falls outside the allowed ranges. First, add the narrowest range that covers the address. Second, include the ranges your other servers use, since a list that you set takes the place of the default and all routes share it.